An upgrade fixes a checkpoint signature failure on Anthropic's Access Transparency transparency log (beta) in one case: the checkpoint bears the hash of the ECDSA key published as signing on the day of the run, and your verifier trusts another ECDSA key. On a planned rotation's switch date, the relevant key is the old or new one, whichever the checkpoint names. Anything else, such as a hash missing from the published fingerprints, is a security finding. The evidence comes from `axt-verify`, which prints 8-hex-digit hashes for all signatures on the checkpoint and for the trusted key that failed.